Enable API Key is an endpoint in the Claude API's beta organization API, called as `POST /v1/organizations/api_keys/{api_key_id}/enable`. It takes an API key that has been disabled and turns it back on. The endpoint has limits: it cannot revive a key that is archived or a key that has expired, and a disabled Admin API key can be turned back on only in the Console.